# Code review: a shell command that rotates a Claude API webhook secret

A teammate submitted this command to give an organization webhook endpoint a new signing secret, the value that the Claude API signs webhook deliveries with:

```bash
curl https://api.anthropic.com/v1/organizations/webhooks/$WEBHOOK_ENDPOINT_ID/regenerate_signing_secret \
    -X POST \
    -H 'Content-Length: 0' \
    -H 'anthropic-version: 2026-10-21' \
    -H "Authorization: Bearer $ANTHROPIC_API_KEY"
```

**Blocking: no beta header.** Organization webhook endpoints are in beta, and every request has to include `anthropic-beta: webhooks-2026-10-07`. As written, this command gets a `404` that looks just as if the API did not exist. The command kept the header that could have been dropped and left out the one that is required: `anthropic-version` is an optional string, while `anthropic-beta` is an array of beta values that must contain `webhooks-2026-10-07`.

**Correct as submitted.** The method and path match `POST /v1/organizations/webhooks/{webhook_endpoint_id}/regenerate_signing_secret`. The variable supplies `webhook_endpoint_id`, the sole path parameter, which is the webhook endpoint's ID as a string with a maximum length of 2048. The request needs no body.

**Warn whoever runs it.** The old secret stops working immediately, and the new one appears only in this response.

The corrected command follows:

```bash
curl https://api.anthropic.com/v1/organizations/webhooks/$WEBHOOK_ENDPOINT_ID/regenerate_signing_secret \
    -X POST \
    -H 'Content-Length: 0' \
    -H 'anthropic-version: 2026-10-21' \
    -H 'anthropic-beta: webhooks-2026-10-07' \
    -H "Authorization: Bearer $ANTHROPIC_API_KEY"
```

A `404` after this fix can mean that Anthropic has not yet turned the feature on for the organization. Organizations with HIPAA readiness enabled do not have access to it.